**Tracer provider, span processors and exporters for the Anthropic Python SDK**

A tracer provider creates OpenTelemetry spans and hands them to span processors, which pass them to exporters. One provider can hold several processors. The Claude Cookbook tracing notebook (October 13, 2026, when SDK spans were in beta) registers an in-memory exporter for printing spans. It adds an OTLP (OpenTelemetry Protocol) exporter only when `OTEL_EXPORTER_OTLP_ENDPOINT` is set, so the same spans also reach the backend.

```python
import os
from opentelemetry import trace
from opentelemetry.exporter.otlp.proto.http.trace_exporter import OTLPSpanExporter
from opentelemetry.sdk.resources import Resource
from opentelemetry.sdk.trace import TracerProvider
from opentelemetry.sdk.trace.export import BatchSpanProcessor, SimpleSpanProcessor
from opentelemetry.sdk.trace.export.in_memory_span_exporter import InMemorySpanExporter

provider = TracerProvider(resource=Resource.create({"service.name": "otel-cookbook"}))
memory_exporter = InMemorySpanExporter()
provider.add_span_processor(SimpleSpanProcessor(memory_exporter))
if os.environ.get("OTEL_EXPORTER_OTLP_ENDPOINT"):
    provider.add_span_processor(BatchSpanProcessor(OTLPSpanExporter()))
trace.set_tracer_provider(provider)
```